A technical writer knows that her coding assistant keeps notes between sessions. Much of the text she works with is pasted from web pages, and she wonders what happens if hidden characters or official-looking tags end up in those notes.

Claude Code 2.1.284 improved auto-memory loading, the step in which Claude Code loads its saved memory. Two kinds of content are neutralized: invisible characters, and tags that imitate Claude Code's own markup. This applies to the `MEMORY.md` file and to recalled memory notes.

The timing is the key detail. The neutralizing happens before the content reaches Claude. If a saved note contains a tag dressed up to look like Claude Code's markup, or characters that she cannot see on screen, they are neutralized during loading in 2.1.284.